**What to ask Claude Cowork for after an engagement survey**

To end up with one page that leaders can act on, a request to Claude Cowork should cover both the analysis and the output. For the analysis, tell Claude to theme the open-text responses, "segment by team and tenure where the data allows," and "separate loud-minority comments from broad signal." For the output, ask for "a one-page People brief" with the top three themes, two or three supporting quotes per theme, and "a draft 30-day action plan for each." Finish by forbidding attribution of any quote to an individual. Together these parts make up Claude Academy's recommended engagement survey prompt.